**Just checking my understanding: saying yes to the prospect list in grow-pipeline doesn't mean I've said yes to sending emails, does it?**

Correct. The grow-pipeline skill in Anthropic's small-business plugin counts four separate decisions: the prospect list, the outreach copy, the send, and the write to your CRM. It tells Claude not to treat one approval as approval for the whole chain. Approving the list lets Claude move on to writing the copy, but the messages still need an explicit batch approval before they go out, and recording anything in the CRM needs its own yes. You can approve one step and decline a later one.